**Can I rely on `fallbacks` to deal with refusals in my Claude batch jobs?**

No. The `fallbacks` parameter turns on server-side fallback in the Messages API, and that feature doesn't apply to batches. A request to Claude's Message Batches API that includes `fallbacks` returns a validation error, so the parameter is rejected and not simply ignored.

Take it out of any request you place in a batch. Refused batch requests then have to be retried by some other means, which makes retrying a separate step in your pipeline. If one function builds both your synchronous and your batched requests, have it omit `fallbacks` on the batch path.